**`viewer`, `users`, `userSettings` and `organization` in Linear**

`viewer` is the authenticated user in the Linear GraphQL API, with fields including `id`, `name`, `displayName`, `email`, `admin`, `isMe`, `teams`, `assignedIssues` and `createdIssues`. `users(filter, first, includeDisabled)` lists workspace members, and `userSettings` holds the user's own preferences and notification settings. `organization` is the workspace itself and carries fields such as `urlKey`, `subscription`, `userCount`, `createdIssueCount`, `templates` and `integrations`. The linear-api skill reference in Anthropic's claude-tag-plugins repository describes all four.

```graphql
{ viewer { id name displayName email admin isMe } }
```